When a claude.ai chat has a session in the cloud, that session can hold its own copy of a file. Sessions started for a chat are removed when the chat is deleted, but sessions launched by those sessions are left in place. The in-session copy is untouched by the Compliance API's Delete file endpoint, which Claude Enterprise organizations use for chat and project files.